# Troubleshooting Claude for Word

Each entry covers one symptom with the Claude for Word add-in.

**The admin deployment fails.** Find out how the admin role was granted. If it was activated through Microsoft Entra Privileged Identity Management (PIM), the Integrated apps page of the Microsoft 365 Admin Center does not recognize it. This is a known Microsoft issue, tracking ID 11126536. Deploy from an account that holds the required role as permanently active instead of PIM-eligible. Individual users can still install the add-in themselves.

**The Admin Center deployment succeeded, but a user cannot find Claude.** The user has to activate the add-in and then sign in. The menu is Tools, Add-ins on Mac and Home, Add-ins on Windows.

**Nothing appears after a custom manifest deployment.** When an administrator deploys by uploading the manifest XML file, the add-in can need as long as 72 hours to reach assigned users, and a restart of the Office app may be required. Once it arrives, Claude is in Word's Home ribbon, and users enter their Claude credentials on first use.

**The computer may be unsupported.** On Windows, Claude for Word requires a Microsoft 365 subscription and Version 2205, build 15202.10000 or later. On Mac, it requires Word version 16.61, build 22040100 or later, along with macOS 13.3 or later. Word on the web is supported too, and in a current browser it is the option for Macs on earlier macOS versions.

**Chat history or uploaded skills are gone on Windows.** Following the September and October 2026 Microsoft 365 updates on Windows, some users were missing both in the Claude add-in. Anthropic was working with Microsoft to solve the issue.